Keeping Claude membership in step with an Identity Provider, for both arrivals and departures, is possible on the Enterprise plan and not on Team. People assigned to the Anthropic app are added automatically until the plan's total seat count is reached, and people removed from the Identity Provider drop out of Claude automatically. Seat types are handed out from the highest available downward, or everyone gets the Enterprise seat on single-seat plans. The mechanism is SCIM provisioning, enabled through SCIM directory sync.